**Exit `10` with `load_regression`**

When an MCP Inspector load run exits `10` with `load_regression`, at least one figure fell behind the saved baseline summary by more than the allowed budget. To see which, read stderr: following the summary, each compared figure gets its own line, unless `--quiet` removed them. Any absolute thresholds on the run, like `--load-max-error-rate`, are evaluated first. The budget comes from `--load-max-regression`; leave that flag off and `--load-baseline` merely reports the differences.